A developer building a real estate listing writer on Google Cloud is filling in her Terraform settings for Claude. She has never created a workspace and isn't sure what to enter where an ID is demanded.

On Claude Models on Google Cloud (Anthropic managed), the Anthropic Terraform provider's required `workspace_id` argument can point to the Default Workspace, so she has nothing to create. She looks up its ID and enters it:

```hcl
provider "anthropic" {
  platform             = "google_cloud"
  google_cloud_project = "my-project-id"
  workspace_id         = "wrkspc_01AbCdEf23GhIj"
}
```

If she later wants another workspace for the listing writer, there are two ways to make one. She can create it in the Claude Console, or apply an `anthropic_workspace` resource in a separate Terraform configuration, which needs `roles/claude.admin`. In both cases the new ID goes into `workspace_id`.